**Placement of a mid-conversation system message**

A mid-conversation `role: "system"` message, which delivers an operator instruction on Claude models that accept system messages, belongs after the newest user message in a Claude API request. That holds even when the user message contains tool results. If the conversation currently ends with Claude's turn, the system message has to wait until the next user message is in place. A request that breaks the placement rules gets a 400 error.